Evidence Skills by Devkind is a plugin in the Claude marketplace. Devkind made it, and its listing carries the "Anthropic verified" mark. The plugin supplies Agent Skills for Evidence.dev, meant for use by AI coding agents. Its listing describes these skills as unofficial, so the "Anthropic verified" mark appears alongside that label on the same entry.